# Which version does what: MCP behavior in Claude Desktop on 3P

Administrators of Claude Desktop on 3P whose devices run different versions can use this guide to predict MCP behavior. "Widget" here means an MCP App, the interactive view rendered in place of a plain-text tool result, from a local MCP server that the user added. A "managed server" is one that the organization deploys through `managedMcpServers`.

| Situation | Earlier versions | Changes in | From that version on |
|---|---|---|---|
| The widget calls a tool that the user turned off or set to **Blocked** for Claude | The call is refused | 19.28495.1 | In a Code session on the device or in WSL, the widget can call its own server's tool with no approval prompt |
| The widget calls a tool that the organization set to `ask` | The call is refused with no question | 20.3155.0 | The user is asked about each call, and the call is refused unless allowed within 45 seconds |
| A managed server sends a redirect | No redirect is followed | 20.10192.0 | An HTTP 307 or 308 is followed if it changes only a slash at the end of the address, and no other redirect from an `http` server is followed |

**Does updating loosen a control?** Moving to 19.28495.1 or later does: the user's own block stops applying to the widget in those Code sessions. Calls to tools that the organization's settings block are still refused.

**Do users need to approve `ask` tools from widgets?** Deploy 20.3155.0 or later.

**Will an update fix a redirecting authorization server?** It won't. On metadata and token requests, no version of Claude Desktop follows a redirect from the managed server's authorization server.